**Will the checkout folder still be there after the session?**

*I was thinking of having a nightly job collect files from the directory my `checkout` hook clones into on our Claude Code self-hosted runners. Can I count on it sticking around?*

You can't. Once a session ends, the runner may remove the path in `CLAUDE_RUNNER_CHECKOUT_PATH`, move it, or leave it in place, so a later job shouldn't assume any one of those outcomes. To capture something from the working tree, use the `post-session` lifecycle hook. That script runs after the Claude Code child process has exited and before the runner tears the workspace down, though it can't fire if the runner terminates abruptly. Self-hosted environments are in public beta on Team and Enterprise plans.